**BambooHR in the Claude Marketplace**

The Claude marketplace carries a listing for BambooHR at claude.com/marketplace/plugins/bamboohr. Its summary line reads "Look up employees, check time off, run reports, and manage goals and hiring." Connecting BambooHR to Claude opens five areas of HR work: looking up employee records, managing time off, running HR reports, tracking hiring, and keeping goals moving.

**Employee records.** Once BambooHR is connected, Claude can answer questions about a company's reporting lines by telling the user who reports to whom. It can also pull the job history of a given employee.

**Time off.** Claude can both read and act in this area. On the reading side, it can check who is out during the current week and how much PTO (paid time off) a person has left. On the acting side, it can submit time off requests and approve them.

**Whose access applies.** All of this work happens under one rule of identity. Every request that Claude makes through the connection runs as the BambooHR user who connected, and it operates under that account's access. A question about an employee's job history, a check on a PTO balance and an approval of a time off request are each carried out as that same user. The access in effect is therefore the access of whichever BambooHR account was used to make the connection.